A startup founder finds that his team's newly designed small proteins outscore every real drug in the comparison table, and he wants that on an investor slide. Binder Gauntlet's back-tests page, in Anthropic's life-sciences repository, says to expect this result. A panel of designed helical miniproteins should score above every real binder in its PD-L1 table, and that is not to be read as tighter binding. The page gives reasons. The structure predictors in the screen, ESMFold2 and Protenix, are most confident about idealised de novo proteins folded from one sequence, and least sure of natural domains and antibody loops. The binder is folded without an alignment, which favours de novo proteins. And a panel selected with these same programs scores well on them by construction. The founder's scores show predictor confidence only.